Noor, an administrator at a publishing house on Claude Enterprise, wants to separate employees who have a personal spending cap from those who inherit one from a group or the whole organization. Her handwritten list of exceptions is out of date.

List Effective Spend Limits (`GET /v1/organizations/spend_limits/effective`), a beta Claude API endpoint that does not support Claude Console organizations, shows this in each row. `source` is the scope the limit was inherited from. In a row whose limit is the member's own per-user limit, `scope` and `source` both take the user-scope shape:

```json
{
  "scope": {"type": "user", "user_id": "user_01WxYzAbCdEfGhJkMnPqRsTu"},
  "source": {"type": "user", "user_id": "user_01WxYzAbCdEfGhJkMnPqRsTu"}
}
```

Here `user_id` is the tagged ID of the member the limit applies to. Noor filters for rows where `source.type` is `user`. Other types include `seat_tier`, `rbac_group` and `organization`.